**I run our AWS account. Is that enough to file a limit increase for Claude Platform on AWS?** *I figured IAM permissions would cover it.*

IAM is only half of the requirement. The request goes through the **Request higher limits** button on the Rate limits page of the Claude Console, and whoever uses it needs the Admin role in the Claude Console as well as these two IAM actions:

```
ListAccountRateLimitIncreaseRequests
CreateAccountRateLimitIncreaseRequest
```

Check both sides before you try. The button serves for rate limits and for the spend cap alike. If you've seen instructions that mention **Request tier increase**, that is the Claude API's button; Claude Platform on AWS customers use **Request higher limits** instead.